**Built-in prompt caching: effect on time and cost**

Prompt caching comes with Claude Managed Agents sessions as a built-in feature. It applies to historical tokens that repeat, which are cached, and it has two effects: processing time goes down and cost goes down. The price of a cache read differs by model, so no single figure describes the saving for every agent. Context compaction and extended thinking are the other two features that Managed Agents sessions include in the same built-in way.